**Q: What's the name for a citation that's real but doesn't actually back up the sentence it's attached to? And is it a big deal?**

The brief-section-drafter skill, in the litigation-legal plugin of Anthropic's claude-for-legal repository, calls this the "misgrounded citation" failure mode. The cite exists and the passage exists, but the passage doesn't support the proposition as stated.

The skill treats it as serious. It says a cite that supports only part of a claim is how a tribunal catches a lawyer stretching, and it calls this "the single most common way a lawyer's credibility erodes in front of a court." Its remedy is to split the cite by element or to narrow the proposition to what the cited passage supports.